Aisha maintains tooling for a city library's virtual events. Her Linux bot authenticates, and now it must enter a Zoom meeting and be told when it has joined, when it is in the meeting and when the meeting ends.

The Zoom Meeting SDK for Linux example in the Zoom plugin for Claude includes `meeting_service_interface.h` and creates two services with `CreateMeetingService` and `CreateSettingService`. It then registers a `MeetingServiceEventListener` with three callbacks, `onMeetingJoined`, `onMeetingEnds` and `onInMeeting`, before calling `Join(joinParam)` on the `IMeetingService`.

```cpp
#include "meeting_service_interface.h"

IMeetingService* m_pMeetingService;
ISettingService* m_pSettingService;

void JoinMeeting() {
    CreateMeetingService(&m_pMeetingService);
    CreateSettingService(&m_pSettingService);

    m_pMeetingService->SetEvent(
        new MeetingServiceEventListener(&onMeetingJoined, &onMeetingEnds, &onInMeeting)
    );

    JoinParam joinParam;
    // fill in joinParam here

    m_pMeetingService->Join(joinParam);
}
```

`JoinParam` carries the join details, such as the meeting number and password, and is filled in before the call.